**Q: Building a custom MCP transport. What's mandatory and what's only recommended?**

Revision 2026-07-28 of the Model Context Protocol (MCP) specification sets two levels. At the MUST level, you preserve three things: the JSON-RPC message format, the MCP message patterns, and the per-request metadata model, in which every request carries its protocol version and client capabilities in `_meta.io.modelcontextprotocol/*` fields. At the SHOULD level, you document three things about your transport: how a connection is established, how messages are framed, and how cancellation works. That documentation is recommended because it aids interoperability with other implementations.